Professor Daniel MacArthur of the Garvan Institute of Medical Research said in Anthropic's customer Q&A that many research leaders he had spoken to called themselves too busy to try AI tools. He argued that these leaders are the people who can benefit most. They already have deep experience in carefully designing research questions and interpreting complex results, which he called exactly what agent-based approaches need. He found it hard to imagine a higher-leverage activity for a lab head than spending a few afternoons getting up to speed with a system like Claude Code.